**Building Rust from the existing cache**

An open-source maintainer has an agent compile her Rust project in a Windows sandbox. Builds succeed with dependencies she already has, but fetching a new one or installing a binary fails. She asks whether a fresh, writable cache would fix it.

In the Anthropic Sandbox Runtime (srt) Windows alpha, `CARGO_HOME` can be pointed at her real cargo directory, which the profile read grant exposes read-only. Cargo then builds from what is already cached there, using `--offline`, but it cannot add to the registry cache or install binaries from inside the sandbox.

The project's README calls this the intended trade. An empty writable cache in the sandbox account's own profile would be no better, it says, because cargo's downloads use the Windows TLS stack, which does not work under the sandbox token.